Aura, a company intelligence and workforce analytics plugin on the Claude marketplace, lists six tools. In the order given on its listing, they are:

```
find_companies
get_company_subsidiaries
get_monthly_headcount
analyze_employee_growth
breakdown_by_job_function
analyze_seniority_levels
```

The names of the first two refer to companies and their subsidiaries. The remaining four refer to workforce topics: monthly headcount, employee growth, job function and seniority level.